**Q: Machine-readable output and a shorter wait for `claude ultrareview`. Possible?**

Two flags on Claude Code's `claude ultrareview` subcommand, which runs the research-preview cloud code review from a script or CI, cover this. `--json` prints the raw `bugs.json` payload in place of the formatted findings. `--timeout <minutes>` sets the maximum number of minutes to wait for the review to finish, and it defaults to 45.

```bash
claude ultrareview 1234 --json --timeout 30
```

That example reviews pull request 1234, waits up to 30 minutes, and emits the raw payload. A review typically takes 5 to 15 minutes, and if the timeout elapses first, the subcommand exits with code 1.